A landscaping contractor named Devon has a notebook full of prompt tips copied from social media. Some help and some contradict each other, and he has no structure to sort them into. He would prefer one method he can remember.

Devon can get that from the 4D Framework, which is taught in the Claude Academy course "AI Fluency for small businesses." The framework has four competencies, each beginning with D: Delegation, Description, Discernment, and Diligence. The course presents them as interconnected, and it describes them as the grounding for every productive AI collaboration in a business. By the end, a learner should be able to define AI Fluency, name all four competencies, and explain how each one applies to small business work. The framework is introduced in the opening part of the course, which has 2 lessons.